**What does putting `&` at the start of a Claude Code message do?**

As introduced in Claude Code 2.0.45, beginning a message with `&` sends it as a background task to Claude Code on the web. The ampersand goes at the front of the message, with the task written after it, for example:

```
& update the README install steps
```

Version 2.0.45 is also the release that added support for Microsoft Foundry, and its changelog entry pointed to https://code.claude.com/docs/en/azure-ai-foundry for documentation.